A data analyst lets Claude finish small jobs in Slack without sign-off, then spends twenty minutes retracing each one to be sure the result is real. His double-checking eats the time he meant to save.

For tasks that Claude Tag (Claude in Slack) closes on its own, the requester should ask Claude to attach proof. The proof can be the source link, the chart, the test output, or the diff, depending on the work. With it in the thread, he can confirm the result without going through every step Claude took.

He adds the request to the task itself:

```text
@Claude fix the date parsing in the weekly report script. Done when the tests pass. Attach the test output and the diff.
```

For a research job, he asks for the source link in the same way.